An organization that has turned off **Check prompts and tool calls** in Inference hooks (Claude Enterprise only) still has prompts going to its AI security server in two cases: the test prompt from **Test connection**, and the circuit breaker's recovery checks after a trip. Both wait for a verdict under the same time budget, so that budget can be adjusted with the switch off. The field to edit is **Prompt verdict timeout (ms)**. A separate timeout governs the beta file checks.